**Blocking a tool when users ignore the restart prompt**

Sofia discovers that a tool on the marketing team's content connector overwrites drafts. She sets it to `blocked` in Claude Desktop on 3P, then remembers that many colleagues leave the app open for days.

In Claude Desktop 20.24353.0 or later, that edit makes the app ask for a restart, but the block doesn't wait for it. Even before the restart, Claude can't use a tool set to `blocked` on a managed MCP server, which is a connector that an administrator deploys to users' devices.

Removing the whole server also takes it away from Claude ahead of the restart, with two exceptions. One is a server that replaces web search or Web Fetch. The other is removing the last server while changing another setting at the same time.